# How to get an output longer than 128K tokens from Claude Opus 5.5

**1. Know the normal ceiling.** On the synchronous Messages API, Claude Opus 5.5 returns at most 128K output tokens. The model accepts text and images, replies in text, and has a context window of 1M tokens. The context window and the output cap are separate limits, so a 1M window does not mean a 1M-token reply.

**2. Estimate the size in tokens.** Claude Opus 5.5 uses the current tokenizer, which arrived with Claude Opus 4.7. There, 1M tokens corresponds to roughly 555k words or 2.5M Unicode characters. At that ratio, a 100,000-word document is about 180K tokens, which exceeds 128K. Estimates carried over from models before Claude Opus 4.7, which fit about 750k words into 1M tokens, would give about 133K and understate the gap.

**3. Switch to the Message Batches API.** The higher limit applies to batch requests rather than to synchronous calls.

**4. Send the beta header.** This value raises the output limit to 300k tokens:

```
output-300k-2026-03-24
```

The feature is in beta. Besides Claude Opus 5.5, it is supported on Claude Opus 5, Claude Opus 4.8, Claude Opus 4.7, Claude Opus 4.6, Claude Sonnet 5.5, Claude Sonnet 5, Claude Sonnet 4.6 and Claude Haiku 5.5.

**5. Budget at batch rates.** The base prices for Claude Opus 5.5 are $4 per million input tokens and $20 per million output tokens. Batch API requests are half price on both, which works out to $2 and $10. A full 300k tokens of output therefore costs 0.3 × $10 = $3.00, plus the input.